Halfway through refactoring a mobile app, Amara notices that one reply from Claude Code took much longer than the ones before it, and she wants to know what caused it. A prompt cache miss is one candidate, because a response is slower and more expensive while the cache rebuilds.

She can run `/usage` and read the `Prompt cache (main)` line. Besides its summary numbers, that line names the likely cause of the last miss, with text such as:

```
likely cause: tool definitions changed
```

The explanation appears only when Claude Code can identify a cause, so a miss may go unexplained. The likely-cause text needs Claude Code v2.1.260 or later, while the line itself needs v2.1.251 or later.